In a chess coaching app on Claude Fable 5.1, a student often fires off two messages in a row. One day the server logs "switch to endgame drills" between them, which produces the order user message, operator note, user message.

That order is invalid for a mid-conversation system message, the `role: "system"` entry that the Claude API accepts within `messages[]` on supporting models and platforms. The entry must either be the last item in the array or be followed by an `assistant` turn. A user message directly after it satisfies neither condition.

The app moves the note behind the student's newest message, where it ends the array:

```json
"messages": [
  ...history,
  {"role": "user", "content": "What should I study next?"},
  {"role": "system", "content": "Switch to endgame drills."}
]
```

On the next request the note stays where it is. Claude's reply now follows it as an `assistant` turn, so the placement remains valid.